**So if I tell the Small Business plugin once that I hate a phrase, it's supposed to drop it everywhere, including invoice reminders and review replies?**

Yes, that is the intent of the design. The plugin, part of Anthropic's knowledge-work-plugins repository, keeps the owner's writing voice in a single shared file, `voice-profile.md`, and states that a correction made in that file fixes all the skills that read it. Its own example is an owner who strikes "just following up": having done so once, the owner should never see that phrase again from any skill. Since `invoice-chase` (overdue-invoice reminders) and `review-reputation` (public review responses) both read the file, a correction recorded there reaches them too.